**`bucket_width` in the Admin Messages Usage API**

In Anthropic's Admin Messages Usage API (`usage_report/messages`), `bucket_width` chooses the length of each time bucket, a fixed interval of aggregated token usage. Three values are supported:

| Value | Interval | Purpose | Maximum buckets per request |
|---|---|---|---|
| `1m` | 1 minute | High-resolution analysis | 1440 |
| `1h` | 1 hour | Medium resolution | 168 |
| `1d` | 1 day | Daily analysis | 31 |

The companion Cost API (`cost_report`) offers only `1d`.